Where does looking end and changing begin? An operator of community game servers wants a repair agent that explores freely but always gets a stronger model's input before altering anything.

The beta advisor tool (`advisor_20260301`) lets an executor model consult an advisor model. Both Anthropic's coding block for Claude Haiku 4.5 executors and its checkpoint block for Opus executors contain this system prompt text:

```text
Hard rule: your first write_file, edit_file, or state-changing bash call on a task must be preceded by an advisor call in the same or an earlier turn. Read-only orientation commands (ls, cat, grep, find) are not state-changing. This is a checkpoint, not a difficulty judgment. It applies to one-line edits too.
```

Grepping logs needs no consult, but the first edit does, however small. The Haiku block is meant for predominantly coding or write-task workloads. The Opus block is not a default and belongs only where Opus was observed skipping consults that would have helped.